**Finding or listing a tool that connects to Claude activity data**

Enterprises looking to monitor Claude can pick a provider from the category they already rely on. The range spans identity, eDiscovery, data security, DLP (data loss prevention), SASE (secure access service edge), AI security posture management, SIEM (security information and event management) and security operations, and AI observability and telemetry infrastructure. All of these providers build on the Claude Compliance API. Vendors have a route in as well: after building such an integration, a security, compliance or IT platform may submit an application to the integrations program.